Usage by product is one of three sections in Claude's connector dashboard, the others being Adoption and Health. For a connector published in the Claude connector directory, it shows tool calls in Claude, Claude Code, Cowork and other Claude products. Anthropic introduced the dashboard in public beta through a Claude changelog entry dated June 8, 2026.